The receiver's acceptance checks for an agent token in self-hosted Claude Managed Agents work as one set, and a request passes only when all of them hold. The token is a short-lived JWT that names an agent, and the receiver is an MCP server or gateway. It needs a signature that verifies under a published key, `iss` equal to the issuer URL, `aud` equal to its own audience, a future `exp`, and an `iat` that is not in the future. It also needs header `typ` of `agent+jwt`, `token_use` of `agent`, and an access rule allowing `agent_id`, because any agent's author can request a token for that audience.